"Require admin approval" is a New member approval mode for Claude Team and Enterprise organizations that puts an admin in front of every join request. The admin reviews and approves requests individually, and a user is not added to the organization until that approval is given. Billing starts at approval, not when the request is sent. If the organization has no available seats at the time of approval, a new seat is purchased.